Learning Terraform in his first month as a junior DevOps engineer, a trainee wants to look at just a handful of vaults to see what the output looks like. His mentor asks how he would later get the complete list.

One argument answers both. The `anthropic_beta_vaults` data source in the Anthropic Terraform provider, which is in public beta, takes an optional Number called `max_items`, the maximum number of items to fetch. For a sample of at most five vaults, he writes:

```hcl
data "anthropic_beta_vaults" "sample" {
  max_items = 5
}
```

When `max_items` is unset or 0, all items are fetched. A value of 0 therefore means no limit rather than an empty result. To get every item later, he can delete the line or write `max_items = 0`.